Fetching details for many funding rounds does not call for one request per deal. The enrichment tool handles batches efficiently, according to the S&P Global plugin's funding-digest skill, so every `transaction_id` collected from successful round lookups is sent together, in one call or a few. The tool in question is `get_rounds_of_funding_info_from_transaction_ids(transaction_ids=[all_funding_ids])`, where the list holds all the funding transaction IDs found for the digest.